To check that a finished Canopy app works from end to end, its specification lays out 12 numbered scenarios. A scenario walks through steps a user would take, such as opening a board or creating an issue, and stops at "Verify" steps to confirm the result, using invented sample projects and issues. These scenarios make up the `final_integration_test` part of `prompts/canopy/BUILD_PLAN.md`, the build plan for Canopy, a JIRA-like project management app. The plan lives in anthropics/riv2025-long-horizon-coding-agent-demo, an archived GitHub repository created for the AWS re:Invent 2025 demo.